**Q: Our only QA is me skimming a sample of responses every Friday. What can that sign off on?**

Free wins, and nothing beyond them. In Claude API cost optimization, a developer's manual review can gate changes that lower spend without lowering output quality, such as turning on prompt caching or moving work to batch processing.

It never clears a tradeoff. Tightening budgets, reducing effort, picking a different model, or adopting a multi-model architecture each changes what the model can do, and overshooting costs quality. Those levers stay marked "needs an eval before applying" until an eval covers the workload in question, however careful the Friday review is.